**Turning capture back on after the interesting part**

A mobile puzzle-app team on Claude Enterprise solved a stubborn build problem with Claude's help on Monday. On Wednesday, a developer writing it up for the engineering blog realizes that organization-wide recording had been off since the previous week. He switches it on and waits for Monday's transcript to show up.

It won't arrive. For a Claude Enterprise organization, re-enabling the Compliance API restarts local session transcript capture from that point onward only. Monday's local session transcript content was never captured, because the Compliance API was off, and it can't be recovered later.

From Wednesday on, capture is running again, and a Compliance Access Key with `read:compliance_user_data` can list sessions and retrieve their transcripts. For future write-ups, the team should check that the **Compliance API** toggle is on before the work starts.